**Briefing: what the ActiveCampaign listing in the Claude marketplace claims**

*Subject.* ActiveCampaign offers a connector, an integration that is added to Claude, through the Claude marketplace. Its listing introduces the company's product with the phrase "the AI marketing platform for growing businesses."

*Stated breadth.* The listing puts the number of tools at 390+ and says that they span campaigns, automations, contacts, deals, and reporting.

*Stated analytical uses.* Four are named. A user can run reports on campaigns, audit automations, check the health of an audience, and review the pipeline. The listing says that this work is grounded in the user's account data.

*Stated working pattern.* The connector is presented as useful for both planning and execution. Past campaigns and customer activity are reviewed in order to decide the next move, after which the work is built and revised directly in the user's ActiveCampaign account.

*Tools that are easy to overlook.* Among the tool names in the listing, four fall outside the larger groups for contacts, tags, and lists. Two concern custom fields on contacts: `list_contact_custom_fields` and `get_contact_custom_field`. The first uses the plural "fields" and the second the singular "field." The other two, `get_profile` and `is_phone_only_contacts_enabled`, open the listing's tool list.

*Attribution.* The platform description, the 390+ figure, and the capabilities above are the listing's own statements.